**Why diagnostic captures contain real user text**

Request bodies recorded to measure lost reasoning on the Claude API hold what end users actually wrote and received, unaltered. On Claude models with preserved thinking, such as Claude Haiku 5.5, the API tests the bytes of the submitted conversation against the record in each `thinking` block's `signature`. Replacing or removing content in the recording changes those bytes and spoils the measurement. That is why redacting a capture is not an option, and the files have to be handled as raw conversations.